**Features of Claude (course module)**

"Features of Claude" is a module of "Building with the Claude API", a Claude Academy course. Its eight lessons are Extended thinking, Image support, PDF support, Citations, Prompt caching, Rules of prompt caching, Prompt caching in action, and Code execution and the Files API. Prompt caching accounts for three of the eight. The "Quiz on features of Claude" follows the last lesson.